# Troubleshooting: keyless Console sign-in in Claude Code

Keyless sign-in is the **Sign in with your Console account** choice at the `/login` prompt. It stores an OAuth token as an Anthropic profile instead of creating an API key, and it requires Claude Code v2.1.242 or later.

## Symptom: the keyless option doesn't appear

Check these causes:

- **Cloud provider.** Claude Code is running against a provider such as Amazon Bedrock, Google Cloud's Agent Platform, Microsoft Foundry, or Claude Platform on AWS.
- **Organization or claude.ai restriction.** Some settings file sets `forceLoginOrgUUID`, which requires logins from specific organizations, or sets `forceLoginMethod` to `"claudeai"`. Any settings file counts.
- **Unreadable managed settings.** A managed settings source exists on the machine (the managed settings file, an MDM profile, or the cached server-managed settings), Claude Code can't read it, and no other managed source supplies a policy.
- **Console method forced, terminal sign-in.** No settings file sets `forceLoginOrgUUID`, you are signing in from the terminal, and your settings contain:

```json
{
  "forceLoginMethod": "console"
}
```

In this last case the option is only hidden at first. It stays hidden until you retry from the error screen after a failed sign-in.

## Symptom: requests fail with an expired profile login error

The sign-in itself has ended. Up to that point Claude Code refreshed the profile's OAuth token for you automatically, but it can't refresh past the end of the sign-in. Sign in again to resume requests.

## Symptom: your organization doesn't allow the keyless route

If your organization turned off sign-ins without an API key, choose **Create an API key** at the `/login` prompt.